**`sudo install -d` creates the MCP tunnel's `data` folder**

`sudo install -d -m 0700 -o 65532 -g 65532 data` makes the `data` folder in the deployment directory of a Claude Enterprise MCP tunnel on Docker Compose. The command sets mode `0700` and assigns both the user and the group to `65532`. Those IDs match `user: "65532:65532"`, the setting under which the stack's containers run. The `setup` service sees the folder at `/data` through the mount `./data:/data`, and its flag `--output=dir:/data` sends its output there.

```bash
sudo install -d -m 0700 -o 65532 -g 65532 data
```